Channels, group direct messages, workspaces, Slack defaults (Claude Tag's Slack page in claude.ai), and channel rules that apply a Bundle to channels by name all leave a Claude Tag Bundle open to API changes. Most other attachments don't, and most of those have no Bundle target, so they can be missing when you list the Bundle's targets. In the Claude Tag API, a beta limited to Claude Enterprise organizations, such a hidden attachment can be what produces `400` `bundle_attachment_not_supported`.